Priyanka administers an architecture firm's Claude organization on the Enterprise plan. She wants only staff to use Claude Tag, the Claude that works in the firm's Slack channels, and she assumes she must first edit every role.

She doesn't. On Enterprise, each built-in role already grants the Claude Tag in Slack capability. Her organization has no custom roles, so one change is enough: on the Claude Tag page (claude.ai's Organization settings › Products › Claude Tag), she clicks Edit on the Who can tag Claude row, picks `Only roles with Claude Tag access`, and clicks Save. Claude Tag is then limited to her organization's members who have connected their Claude account.

If she later wants just the design leads to have it, that option alone won't get her there. Narrowing further takes a custom role that grants or withholds the capability.